**Where a P-384 tunnel CA came from**

An ECDSA P-384 certificate authority (CA) is what release 3.0.0 of the Claude Enterprise MCP tunnel stack (December 15, 2026) produced whenever its setup component created a CA. To trace such a CA back to software, follow the setup component to the image that ran it. In that release the image was the proxy image, published as `tunnel-gateway` at version `v1.0.0`.